# Reviewer comments on a proposal for a reporting agent on Claude Managed Agents

The proposal describes an agent that fetches data from a third-party API and writes a weekly report. Four of its statements need revision.

> "The agent will run in a self-hosted sandbox and get its API key from an `environment_variable` vault credential."

These two choices are incompatible. That credential type swaps a placeholder for the real secret as the request leaves, which requires Anthropic-managed egress. Self-hosted sandboxes do not support it. Drop one of the two.

> "We will reuse the admin key, since we already have it."

The report only reads data. An agent can perform any action its key allows, so an admin key widens the damage if the agent behaves unexpectedly. Issue a key restricted to the reads that the task needs.

> "Our formatting rules will be pasted into each conversation."

A prompt suits instructions for a single, one-off task. These rules recur weekly, which makes them a fit for a skill: a reusable resource in the filesystem that holds workflows, context and best practices and loads on demand. With a skill, the rules do not have to be supplied again in every conversation.

> "Every call needs `managed-agents-2026-04-01`, including the ones that manage skills."

Only part of this is right. Creating the agent uses that beta header. Custom skill definitions are managed through the separate Skills API, which is out of beta and works without any beta header.